**How to control the cost of user uploads on the Claude API**

When users can submit text, images, PDFs or spreadsheets of any size, input-token cost is set by whatever they happen to send. A short intake pipeline in front of the Claude API puts the application back in control.

**Step 1: Count first.** Send the user-supplied input to the token-counting endpoint before the real request. The endpoint acts as an ingestion gate: input within your size limit passes through, and oversize input is handled separately.

**Step 2: Choose a treatment for oversize payloads.** There are three options: truncate the input, summarize it, or route it to the Files API.

**Step 3: Compute over tables instead of inlining them.** For a large table or artifact, pair the Files API with code execution. The file is mounted in the sandbox, Claude computes there, and the answer alone enters context. A request for the total of one column in a long spreadsheet suits this path well. If the task has nothing to extract or compute, skip it: the sandbox round-trip then adds tokens without removing any, and sandbox container time bills hourly once the free allowance is used.

**Step 4: Downscale images and PDFs before sending.** Claude's vision inputs are tokenized by pixel area, at roughly one token for each 28×28 patch. A mostly blank screenshot therefore costs about as much as a dense one of the same dimensions, because the price follows resolution and not information content. Resize to what the task needs. A safe default is 1280×720, which caps an image near 1,200 tokens: 921,600 pixels divided by 784 pixels per patch comes to about 1,175.